# Worked example: deciding which daily-brief file to edit

A developer runs the daily-brief quickstart from `anthropics/claude-quickstarts`, a scheduled Claude Managed Agents deployment that posts a weekday brief to Slack. She is moving to another time zone, wants to cover more repositories, and wants to preview the result. Two files in `agents/daily-brief/` matter. `agent.md` has the model and tools in frontmatter and the run steps as its body. `deployment.md` carries the schedule, time zone, budget, vault and memory stores, with the first message as its body.

**The move** means two edits in `deployment.md`. The `timezone` setting decides when the cron fires, and the first message names the zone the agent uses for dates, so she updates both at once.

**The extra sources** make her think about cost. In the authors' tests, doubling the sources added roughly a third. A busy day there, meaning two channels and two repositories with around 140 messages and 25 pull requests between them, cost about $1.50 on Claude Opus 5 and about $1.00 on Claude Sonnet 5. Runs that found every source unreadable cost $0.15 to $0.30. Those tests came before the default model moved to Claude Sonnet 5.5, so she relies on the cost that `scripts/run.sh` prints. To trade depth for cost she would change `model:` in `agent.md`.

**The preview** is a dry run. She sets the `state` store to `access: read_only` in `deployment.md` and applies. Nothing is posted, the brief appears in the agent's final message, and the bookmarks that record where each source was last read cannot move.